**Can I only use the Claude plugins that are listed in the app?**

*I assumed the list was all there is, but a colleague says she has one that isn't on it.*

She could have added it in one of two other ways. The plugins page in claude.ai and the Claude desktop app (claude.ai/customize/plugins) supports three routes:

1. Select a listed plugin, read what it contains, and select **Add**.
2. Use **Add > Add marketplace** to add a marketplace, which is a Git repository containing plugins.
3. Use **Add > Upload plugin** to upload a plugin file.

Anthropic's directory checks don't cover the second and third routes, so stick to sources you trust. On Team and Enterprise plans, an Owner decides whether members can add their own.